**Timeline: features introduced in Claude Code 2.1.287 and their follow-ups**

**2.1.287**

- Claude Mods arrived, letting plugins modify deeper behavior of Claude Code.
- A built-in mod called "You should know" came with them. Its side agent watches the session and flags things that the user or Claude might miss. It is for first-party sessions with telemetry on and is enabled with `/plugin enable cc-plugin-you-should-know@builtin`.
- The agents view gained an `n:<text>` filter matching session names and tasks. Filters began to show matches in collapsed sections, and Enter opened the first match.
- The self-hosted runner got a built-in `gh api`, REST only, for sessions using Anthropic-managed git on macOS and Linux machines without the GitHub CLI installed.

**2.1.288**

- Mods gained `$.ui.selection()`, which returns the text last selected in fullscreen mode and, when the selection lies within one transcript row, that row.
- "You should know" notes were improved to say "we", "the main agent" or "you", depending on who was responsible for a decision.
- With the `n:` filter, Enter was changed to open the session whose name matches best instead of the top row.
- Cloud sessions whose image has no GitHub CLI received a built-in `gh api`. On the self-hosted runner, a refused gh command began printing its `gh api` equivalent, and `--paginate` began following every page of a repository's lists.

**2.1.289**

- The line a mod's author sees when its band or pane fails to draw was improved to name the mod and say that nothing was drawn.